**Clearing a cached MCP failure for `claude -p` runs**

*Q: My `claude -p` jobs print `Skipping connection (recent failure cached; ...)` for a plugin's server. How do I get the next run to try again without waiting out the 15 minutes?*

Reconnect the server from an interactive Claude Code session that matches your runs. The message means a connection to the plugin's stdio MCP server failed less than 15 minutes earlier. The interactive session needs all of these:

- It loads the same plugin.
- It runs on the same machine.
- It uses the same operating system account.
- It has the same `CLAUDE_CONFIG_DIR` value.

In that session, open `/mcp` and reconnect the server. After it connects there, Claude Code attempts the connection in your next `claude -p` run.